An Admin API key created the new workspace without complaint, so a developer at a car-wash booking service added more to the same Terraform configuration: an agent for rescheduling appointments and a service account for CI. Neither worked.

With the Anthropic Terraform provider on the Claude API, an Admin API key has a limited reach. It is accepted for workspaces, workspace members, external keys, OpenTelemetry destinations and organization user data sources. Even there, changes to workspace members, external keys or OpenTelemetry destinations should use a token with the `org:admin` scope.

The key is not accepted for Claude Managed Agents resources. It also fails for service accounts, workspace service accounts, federation issuers, federation rules and federation rule workspaces, whose endpoints need an `org:admin` token.

The agent needs a workspace-level credential, such as a workspace-scoped Developer API key. The service account needs a federation rule with `org:admin` or a login with `--scope org:admin`.